`identityTokenProvider` is the Anthropic TypeScript SDK option that hands the Workload Identity Federation (WIF) token exchange and refresh loop over to the SDK. Each language has its own name for it: `identity_token_provider` in Python, `identityProvider` in PHP, `IdentityTokenProvider` in C#, `option.WithFederationTokenProvider()` in Go, `IdentityTokenConfig` in Java and `.identity_token()` in Rust. Where the option accepts a token provider, a Google Cloud workload calling the Claude API should pass one that returns a fresh identity token from the metadata server.